**Q: A pipeline generates the eval cases for our Claude API project, and I found several bad ones. My plan is to hand-fix those and filter out anything else that looks off. Reasonable?**

Fix the generator instead. When cases come from a pipeline, a problem in the output is a symptom of something wrong upstream. Patching the individual items you happened to notice leaves siblings of the same bug elsewhere in the set.

Say you found a few cases with a cut-off expected answer. Whatever step produced them may have done the same to cases you haven't read. Trace the defect back to its cause in the pipeline, adjust the generator and regenerate the cases, rather than relying on a filter or manual edits.